**When I list the workspaces on a telemetry destination, the most recently added entry should come back first, correct?**

Correct. The Claude API's List Telemetry Destination Workspaces endpoint returns the workspaces on a destination's workspace list with the newest entry first:

```
GET /v1/organizations/telemetry_destinations/{destination_id}/workspaces
```

Replace `{destination_id}` with the ID of the telemetry destination, an OpenTelemetry destination registered for your organization. This call is how you read the list for a destination that uses `include` or `exclude` coverage, because that list is not carried in the destination object itself. The ordering follows the list's entries, so the latest addition appears at the top.